An application using the TypeScript Agent SDK can learn from each result how many of its human-origin messages had not yet left Claude Code's command queue at the moment the result was produced. Only messages sent with `origin: { kind: "human" }` are counted. Task notifications and messages lacking that `origin` are skipped, so another turn can follow even when the number is `0`. The number is in `queued_turn_count` on `SDKResultMessage`, a field that requires Agent SDK v0.3.242 or later.